`.customId(...)` on `BatchCreateParams.Request.builder()` in the Anthropic Java SDK names one request inside a Claude Message Batches API batch, which is a group of Messages API requests processed asynchronously. The same string comes back on that request's result through `response.customId()`. This round trip matters because the API returns results in any order, so a result's position says nothing about which request produced it. Always match results by ID. Here `requestParams` is a built `BatchCreateParams.Request.Params` and `response` is one `MessageBatchIndividualResponse`.

```java
BatchCreateParams.Request.builder()
    .customId("request-1")
    .params(requestParams)
    .build();

// when reading results
String id = response.customId(); // "request-1"
```